Once a knowledge graph built with Claude grows beyond a few hundred thousand edges, it needs a database instead of in-memory storage. No rewrite of the extraction or resolution code is involved, since storage is the sole part being swapped. Two kinds of destination fit the schema: a property graph (Neo4j, Neptune) or Postgres tables. Below that threshold, the Claude Cookbook's Python pipeline can keep using NetworkX with no database at all.